Felipe wants his report-writing agent to have its work checked against a goal and revised until it passes. He saw evaluation events among the Bedrock stream's event types and sent a goal definition, which came back with a 400 error.

Outcomes are not supported in Claude Managed Agents (beta) on Amazon Bedrock, so a request that sends `user.define_outcome` fails with 400. When the error has details, `error.details.error_code` is `feature_unsupported_on_platform`.

The stream's event types still define three evaluation events. `span.outcome_evaluation_start` marks the beginning of a cycle. `BetaManagedAgentsSpanOutcomeEvaluationOngoingEvent` is a periodic heartbeat that tells a running evaluation from a stuck one. `span.outcome_evaluation_end` carries the verdict and aggregate token usage. A `needs_revision` verdict means another cycle follows, while `satisfied`, `max_iterations_reached`, `failed` and `interrupted` are terminal. On Bedrock, Felipe should remove the `user.define_outcome` call.